Letting a user pick a different camera, microphone or speaker takes two steps in the Zoom Video SDK for Web, following the Zoom plugin's video-sdk/web skill. First the app lists what is available on `stream`, the object from `client.getMediaStream()`: `getCameraList()` for cameras, `getMicList()` for microphones and `getSpeakerList()` for speakers. Then it applies the choice by awaiting the matching call, which is `switchCamera(cameraId)`, `switchMicrophone(micId)` or `switchSpeaker(speakerId)`.

```javascript
const mics = stream.getMicList();
await stream.switchMicrophone(micId);
```